**Q: If I mark an attribute sensitive in Anthropic's Terraform provider, tfcompat won't label it as a sensitivity change, right? Anything else like that?**

Right. `tfcompat`, which compares provider builds from checkouts OLD and NEW in anthropics/terraform-provider-anthropic, cannot detect that an attribute became sensitive; the finding is a planned update instead. A failure tied to no file or resource is not located and appears as one finding for the whole workspace. The tool also cannot detect how NEW plans a configuration that OLD validates but refuses to plan, such as one for an imported resource, or a destroy that OLD refuses. Type changes go undetected on computed data source attributes and on resource attributes that OLD holds only as null.